**`output_config.format` with streaming turned on**

`output_config.format` is the Claude API request field for JSON outputs, which make Claude's response follow a JSON schema. In a streamed request, the JSON arrives one key and value at a time. A long string value usually switches to word-by-word delivery after its first 200 bytes. Three kinds of values can arrive all at once instead: a list of strings or numbers; a string whose schema has `enum`, `const`, `format`, or `pattern`; and any long string on Amazon Bedrock or on Claude Models on Google Cloud (Google managed).